`fallbacks` is the request field used for server-side fallback on Claude Platform, in which another model can take over a refused request. The field is governed by rules of three kinds: rules for the field's contents, rules for how the settings of each attempt resolve, and rules for how it works with other features. The reference topic Server-side fallback requests holds them.